Each squad at a car-dealership software company has been adding its own address for Anthropic's notifications, and the newest squad's request comes back with a `400`.

One likely cause is the cap on organization webhook endpoints, a beta feature of the Claude API: an organization can have at most 32, and a request that would give it more returns `400`. The Python SDK shows what is registered:

```python
client = anthropic.Anthropic()

endpoints = client.beta.organization.webhooks.list()

for endpoint in endpoints:
    print(f"{endpoint.id}: {endpoint.url} ({endpoint.state})")
```

A list returns up to 20 endpoints by default, and `limit` raises that to 100. Unneeded endpoints can be removed with `DELETE /v1/organizations/webhooks/{webhook_endpoint_id}`. An endpoint can also carry several event types in `enabled_events`; an update replaces that whole list, so it must include the existing types too.